**Q: Am I remembering correctly that Claude Code 2.1.70 stopped `/rename` from waiting until Claude finished working? And did it touch compaction too?**

You're right on both counts. In Claude Code 2.1.70, `/rename` was improved to work while Claude is processing, where before it was silently queued.

Compaction, the step that summarizes a conversation, was changed to preserve images in the request sent to the summarizer. Keeping the images allows the prompt cache to be reused, which Anthropic's changelog credits with faster and cheaper compaction. The same release also reduced re-renders of the prompt input during turns by about 74%.